**I assumed the Claude usage report hands back a whole month at once, but I only got a week of daily numbers. Can I get more, or hourly data?**

A week is the default. On the Claude API's legacy `GET /v1/organizations/usage_report/messages` endpoint, `bucket_width` sets the granularity to `"1d"` (the default), `"1h"` or `"1m"`, and `limit` caps how many time buckets a response holds. The default and maximum `limit` follow the width:

- `"1d"`: default 7 days, maximum 31 days
- `"1h"`: default 24 hours, maximum 168 hours
- `"1m"`: default 60 minutes, maximum 1440 minutes

For a month of daily figures, send `limit=31`. For hourly data, send `bucket_width=1h`. New integrations should use `GET /v1/organizations/analytics/usage` rather than this legacy endpoint.